# Worked example: a scheduled task that sends a file in Claude Desktop

A team wants a new scheduled task to produce a report and send it to one of the organization's managed MCP servers. The computers run Claude Desktop v19.56994.1 (2026-12-22), the managed setting `autoModeEnabled` is `true`, and the administrator has deployed this JSON, the form for non-MDM or Bootstrap configuration:

```json
{
  "mcp": {
    "fileUploadsEnabled": true,
    "fileDownloadsEnabled": false
  }
}
```

**What does the JSON allow?** The two fields correspond to the boolean MDM keys `mcpFileUploadsEnabled` and `mcpFileDownloadsEnabled`, which v19.28495.1 (2026-12-15, also covering 19.28495.0) introduced. Here uploads to managed MCP servers are allowed and downloads from them are not.

**In which mode does the task start?** It starts in Auto mode. Version 19.56994.1 made that the starting mode for new scheduled tasks, and for projects with a main chat, when `autoModeEnabled` is `true`.

**What if the task calls a write tool of a built-in server?** A change to `managedMcpServers` in v19.39161.1 (2026-12-17) applies. In a task in Auto mode, the safety check decides on most such tools in place of an approval card. A tool that `toolPolicy` sets to `ask` still asks.

**Does the report go out on the first run?** It does not leave until a person approves. Version 19.56994.1 introduced one question per server before the first file that Claude sends, and another before the first file that it saves. A scheduled task moves no files until a user approves.